# The 25 Required Charts Compared by Report Section

Task 4 (Chart Generation) of the initiating-coverage skill, found in the equity-research plugin of Anthropic's anthropics/financial-services GitHub repository, assigns its 25 required charts to six sections of the report. The sections differ considerably in size, from one chart to seven.

| Report section | Count | Charts |
|---|---|---|
| Investment Summary | 1 | chart_01 Stock Price Performance (12-24 months) |
| Financial Performance | 6 | chart_02 Revenue Growth Trajectory; chart_03 Revenue by Product; chart_04 Revenue by Geography; chart_10 Gross Margin Evolution; chart_11 EBITDA Margin Progression; chart_12 Free Cash Flow Trend |
| Company 101 | 7 | chart_05 Company Overview/Timeline; chart_06 Key Milestones Timeline; chart_07 Organizational Structure; chart_08 Product Portfolio Overview; chart_09 Customer Segmentation; chart_15 Market Size Evolution (TAM); chart_16 Competitive Positioning Matrix |
| Competitive & Market | 2 | chart_17 Market Share Breakdown; chart_18 Competitive Benchmarking |
| Scenario Analysis | 2 | chart_13 Operating Metrics Dashboard; chart_14 Scenario Comparison (Bull/Base/Bear) |
| Valuation | 7 | chart_28 DCF Sensitivity Heatmap; chart_29 DCF Valuation Waterfall; chart_30 Trading Comps Scatter Plot; chart_31 Peer Multiples Comparison; chart_32 Valuation Football Field; chart_33 Price Target Scenarios; chart_34 Historical Valuation Multiples |

In these titles, TAM means total addressable market, DCF means discounted cash flow, and comps are comparable companies.

Company 101 and Valuation are the two largest groups, with seven charts each, and together they hold 14 of the 25. Financial Performance follows with six. Chart numbers do not always run in order within a section: Financial Performance jumps from chart_04 to chart_10, and Company 101 jumps from chart_09 to chart_15. Only the Valuation section has an unbroken run of seven, from chart_28 through chart_34.